Plan for a stretch in which you make no commits, stay on the same branch, leave files unedited, and keep Claude Code running. Expect that the job may run long and that its token use may be significant. These conditions apply from start to finish of the Claude Security plugin's attack surface analysis, the examination of attacker-reachable code that you launch with `/claude-security:attack-surface-analysis`.